**Q: So my agent gave me the right Celsius figure, which is nice, but honestly I can't tell whether my converter ran or Claude simply knew the answer. Is there a way to see?**

Look at the messages that arrive before the final answer. In the Claude Agent SDK, `AssistantMessage` objects contain the tool calls Claude made during a turn, each as a `ToolUseBlock`. Print those blocks as they arrive, then print the text of the final `ResultMessage`. The output shows when Claude is using your custom tool versus answering from its own knowledge. In Python, with `options` registering your tool server:

```python
async for message in query(prompt=prompt, options=options):
    if isinstance(message, AssistantMessage):
        for block in message.content:
            if isinstance(block, ToolUseBlock):
                print(f"[tool call] {block.name}({block.input})")
    elif isinstance(message, ResultMessage) and message.subtype == "success":
        print(message.result)
```

Because tool search is on by default, a `ToolSearch` call may appear in the log too, so check for your own tool's name.